The `wait` entry in Anthropic's async tool loop example for the Claude Messages API has a different shape from the custom tools next to it. It consists of `type` (`wait_20261101`), `name` (`wait`) and `max_wait_seconds`, and it carries neither a `description` nor an `input_schema`. A custom tool such as `list_packages` has `name`, `description` and `input_schema`. The Python lines below show both shapes.

```python
{
    "name": "list_packages",
    "description": "List the packages in the repository.",
    "input_schema": {"type": "object", "properties": {}},
},
{"type": "wait_20261101", "name": "wait", "max_wait_seconds": 600},
```